Zoom Realtime Media Streams (RTMS) provides real-time access to five kinds of live data: audio, video, transcript, chat and screen share. The data can come from Zoom meetings, webinars and Video SDK sessions. This description is given by the `zoom-rtms` skill, the reference for live Zoom media pipelines in the partner-built Zoom plugin for Claude, published in the GitHub repository anthropics/knowledge-work-plugins.